A training coordinator must estimate how long it takes for agent-building skills to spread from a small pilot group to a whole company. ABC Legal, a U.S.-based legal document delivery company, offers one timeline in Anthropic's August 2026 customer story. Its 15-person steering committee, none of them software developers, built Claude Managed Agents using Claude Code, and all 15 had working agents within a week. Those builders went back to their teams and trained others. Within a month, roughly 50+ agents were running across ABC Legal. Each agent has a name, an owner and a single job, and at the time of the story the company had an agent at most stages of the legal filing process and the operations around it.